`/v1/messages/count_tokens` is the token counting endpoint on Claude Platform. It counts the tokens in a message before the request is sent and returns the total as `input_tokens`. Token counting's eligibility for zero data retention (with restrictions for Covered Models) and for HIPAA readiness applies to this endpoint. A response looks like this:

```json
{ "input_tokens": 88 }
```